**Q: How much of Sim Francisco's code did Claude write, and how did the team check it?**

Claude Opus 4.8 wrote all of it, both the front end and the back end, and it also verified the backend's behavior end to end. Sim Francisco, the second-place project at the Claude Opus 4.8 Build Day hackathon, models San Francisco's population with synthetic residents drawn from US Census data. To check the model's work, the team had Claude operate alongside two other agents, a verifier and an adversarial agent. That arrangement was used to build a backend that reproduced the city's real demographic distributions.